**`domain_already_exists` in the Claude Tag API**

`domain_already_exists` signals that a Bundle already contains a domain entry, a rule that allows or blocks hosts, with the same `match` and `action` as the one in your request. The Claude Tag API, which is in beta and open only to Claude Enterprise organizations, sends it with status `409`:

```text
another Bundle Domain of the bundle has the same match and action
```

The order of the lists inside `match` is ignored in the comparison. The ID of the existing entry appears in `error.details.domain_id`.